Order matters when a Swift app renders Claude's text and its server tool calls (such as web searches) in sequence. Testing for `.text` first would also match the calls, because each one is an empty text segment of the `Transcript.Response` entry. With Claude for Foundation Models (beta; iOS, macOS, visionOS, watchOS 27), the check to run first is `claudeServerToolActivity(for:)`, which returns a `ClaudeServerToolActivity` for a call and `nil` otherwise:

```swift
for segment in entry.segments {
  if let activity = entry.claudeServerToolActivity(for: segment) {
    print(activity.content)
  } else if case .text(let text) = segment {
    print(text.content)
  }
}
```